Teams that manage a Claude apps gateway on ECS Fargate with the example Terraform module from anthropics/claude-code are advised to keep state shared, locked and away from git. Locking can come from `dynamodb_table`, or, on Terraform 1.10 and newer, from S3-native locking through `use_lockfile`. The README's way to get all of this is an S3 backend declared in `backend.tf`, with a key such as `claude-gateway/ecs`:

```hcl
terraform {
  backend "s3" {
    bucket       = "<your-tf-state-bucket>"
    key          = "claude-gateway/ecs"
    region       = "us-east-1"
    use_lockfile = true
  }
}
```